An infrastructure engineer at a games studio, Kenji, has to set up the configured places in which his team's Claude sessions are created. He needs to make a new one, page through those that exist, inspect one and change its settings later.

The Claude API beta reference calls each of these an environment and offers four endpoints for Kenji's tasks:

```
POST /v1/environments
GET  /v1/environments
GET  /v1/environments/{environment_id}
POST /v1/environments/{environment_id}
```

The first creates a new environment with the specified configuration. The second lists environments with pagination support, so a long list can be read a page at a time. The third retrieves a specific environment by ID. The fourth updates an existing environment's configuration. Creating and updating both use `POST`; the difference is that an update includes the `environment_id` in the path.